**How a consent dialog relates to being tricked into installing an MCP server**

*Someone on social media posted a "handy MCP server, one click to install" link. If people get talked into clicking these, how does a popup help?*

It puts the command in front of you before anything happens. Under SEP-1024, a Final Model Context Protocol (MCP) proposal created 2025-07-22, clients with one-click local server installation must display the exact command, untruncated, with all arguments. The proposal says this counters social engineering, meaning manipulation of the person, by forcing users to consciously review commands before execution. One exception is acknowledged: advanced attackers may craft obfuscated commands that appear legitimate, so a reviewed command can still be harmful. For authoritative requirements, the current MCP specification takes precedence over SEP-1024.